MVB Bank's teams identified more than 130 AI use cases, ranging from an internal knowledge assistant to further operational automations, according to Anthropic's case study. Mike Giorgio, COO and CIO at MVB Bank, said: "We think like a technology company that happens to be a bank." Larry F. Mazza, the bank's CEO and President, said MVB sees a lot of future upside from an operating leverage and cost management perspective.